Zoom Phone Monitoring Groups and Outbound Calling scopes share one shape in the granular OAuth scopes reference of the Zoom plugin for Claude (anthropics/knowledge-work-plugins):

```
phone:<action>:<resource>:<admin|master>
```

The action is `read`, `write`, `update` or `delete`. Every endpoint in those two groups appears twice, once with a scope ending in `:admin` and once with a scope ending in `:master`. Neither group lists a scope without one of those suffixes. Updating a monitoring group, for example, is given as `phone:update:monitoring_group:admin` and `phone:update:monitoring_group:master`.